# Decision guide: React hooks or the core Zoom Video SDK client?

A React developer building on Zoom Video SDK has two packages to draw on: the core `@zoom/videosdk` and the React SDK `@zoom/videosdk-react`. The React SDK is designed to work alongside the core package, so the choice is made feature by feature, and one app can use both. This guide follows the Zoom plugin's React hooks reference in anthropics/knowledge-work-plugins.

**Use a hook when the need is a common pattern.** The React SDK keeps seven custom hooks in `src/hooks/`:

| Need | Hook |
|---|---|
| Session lifecycle | `useSession` |
| All participants | `useSessionUsers` |
| The local user | `useMyself` |
| Video capture | `useVideoState` |
| Audio state | `useAudioState` |
| Screen sharing controls | `useScreenshare` |
| Users who are sharing a screen | `useScreenShareUsers` |

**Use the underlying client when the feature is advanced.** Import `ZoomVideo` from `@zoom/videosdk` and call `ZoomVideo.createClient()`. The reference's examples are the chat client and the recording client.

```tsx
import ZoomVideo from '@zoom/videosdk';

const client = ZoomVideo.createClient();
const chatClient = client.getChatClient();
const recordingClient = client.getRecordingClient();
```

**Weigh the benefits that the reference claims for the React SDK.** It names five. "Simplified State" means that participant state is managed automatically. "Reference Stability" means that the hooks maintain stable references. "TypeScript Support" means that full type definitions are included. "Flexible" refers to use alongside the core SDK, and "Customizable" means that the components accept standard React props.

An app that needs a participant list and chat, for instance, would take the list from `useSessionUsers()` and the chat client from `client.getChatClient()`.